**Am I right that Pinterest Ads Optimizer - Automations.app has a skill for working out how my audiences and placements are performing?**

Yes. The plugin, listed in the Claude marketplace on claude.com, includes pinterest-ads-audience-placement, and its listing describes the job this way: "Diagnose Pinterest audience and placement performance from comparable ad group reporting." Audience refers to who sees the ads, and placement refers to where they appear. Note the condition on the input: the diagnosis is drawn from ad group reporting that is comparable. The skill is one of the plugin's 12 Pinterest Ads skills, all of which are listed as read-only.